**No Connect tokens section on an existing tunnel's page**

You view the page of an existing MCP tunnel in claude.ai and cannot find a **Connect tokens** section. That absence is one of the signs to watch for. The other two are visible markers: a **Beta** badge, or the words **Beta token**. Any of the three tells you that the tunnel is a research preview tunnel, and for Claude Enterprise customers in that position the first thing to read is "Upgrading from research preview".